**Hosting requirements for the Inference hooks verdict endpoint**

The verdict endpoint is the URL where Claude Enterprise Inference hooks send prompts and tool calls for an allow or deny decision from your AI security server. Four properties are required of it:

* The scheme is `https://`.
* The port is 443.
* The host is publicly routable.
* The URL is reachable without redirects.

Reverse-tunnel hosts, meaning ngrok and similar services, are unsupported because Anthropic's network policy blocks them. Put the server on a domain you control, including for testing.